An operations assistant at a furniture retailer has Claude work through a slow supplier website in her browser. Some runs take around two minutes, and she noticed that work which visibly finished on screen sometimes never came back as a result. She started splitting each job into tiny pieces to avoid losing it.

The feature involved is Claude in Chrome, and the limit she met applies to a long `browser_batch` call. Claude Code 2.1.326 (November 16, 2026) raised the time such a call has to answer from 90 seconds to 150 seconds, so that fewer finished results are lost.

A two-minute call is over the old 90 seconds and inside the new 150. The limit was extended, not removed, so a call that needs longer than 150 seconds still exceeds it. Running `claude --version` shows whether her installation is 2.1.326.